**Setup calls to remove when an agent application moves to Bedrock**

Code that registers a sandbox, uploads skills and uploads input files has nothing to call once a Claude Managed Agents application moves from the Claude API to Amazon Bedrock, where the service is in beta. The sandbox is picked by passing an ARN (Amazon Resource Name) when the session is created. Skill folders and input files sit inside that sandbox, and Amazon S3 can hold them if the sandbox is AgentCore Runtime. The three APIs that drop out of the migrated code are the environments API, the Skills API and the Files API.